To avoid repeating himself, the builder of a campfire ghost-story generator put a thinking setting on his first backup model only, assuming the second backup would inherit it.

```json
[
  {"model": "claude-opus-5", "thinking": {"type": "adaptive"}},
  {"model": "claude-sonnet-5-5"}
]
```

This is the fallback list of the client-side refusal fallback middleware, a beta part of the Claude SDKs, and its entries never build on each other. Each retry begins from the original request and applies exactly one entry. If the second entry runs, the retry is the original request with `claude-sonnet-5-5` as the model, and the first entry's `thinking` plays no part.

A setting meant for both backups must be written in both entries, or on the request. On streaming requests in TypeScript, C#, Java and Ruby, only an entry's `model` and `speed` apply.